A test engineer for a text adventure game wants to see what happens when a familiar Claude request field carries a different shape than usual, a single string where a list is documented. The plain string isn't the type that the Java builder method documents, and he is about to drop down to raw HTTP.

The Anthropic Java SDK allows this from the builder. To give a documented JSON body parameter or property a value that is undocumented or that the SDK doesn't support, pass a `JsonValue` to its builder method:

```java
MessageCreateParams params = MessageCreateParams.builder()
    .maxTokens(1024L)
    .addUserMessage("Hello, Claude")
    .model(Model.CLAUDE_OPUS_5_6)
    // For illustration: a string in place of the documented list
    .stopSequences(JsonValue.from("STOP"))
    .build();
```

`JsonValue` comes from `com.anthropic.core`. On a Messages request the technique doesn't apply to `model`, `maxTokens` or a non-null `thinking` value.